Amara, a junior developer at a museum, copied a colleague's C# snippet into the exhibit-guide app that she is building with Claude. The snippet refers to `EnvironmentUrl`, and her project does not recognize the name, although the same lines work on her colleague's machine.

A version mismatch is the first thing to check. Both developers use `Anthropic.Foundry`, the Foundry package of the Anthropic C# SDK, but Amara installed 0.2.0 in December 2025 and never updated. `EnvironmentUrl` was added to the client in version 0.3.0, released on 2026-01-06, and it was the only feature listed for that release. Amara should compare the package version in her project with her colleague's and move from 0.2.0 to 0.3.0, the release that introduced `EnvironmentUrl`.